**What Claude Cowork produces from an audit folder**

Claude Cowork, given an audit folder in the Claude desktop app, reviews the entire folder, produces a rename mapping organized by control area, identifies coverage, and flags potential gaps. Its report can include a document inventory by type (policies, procedures, contracts and agreements, evidence and logs, training records) and a comparison of well-covered control areas with those that may need attention. It can also name specific gaps, such as no evidence of incident response testing or no restoration test evidence.